`EnvironmentWorker` and `ant beta:worker poll` are the two ways to run a worker for a self-hosted environment in Claude Managed Agents, where tool execution happens on infrastructure you control. `EnvironmentWorker` comes from the SDK and is the primary path. `ant beta:worker poll` belongs to the `ant` CLI and has two limits: its toolset is fixed to the built-in tools, and it does not mount memory stores. An agent that depends on custom tools or on a memory store is therefore served by the SDK worker.